The `checkout` field (`Checkout` in C# and Go) picks which revision of a mounted GitHub repository a Claude Managed Agents (beta) session checks out. It belongs to the `github_repository` resource and takes one of two objects: a branch, identified by `name`, or a commit, identified by `sha`. Since the field is optional, leaving it unset gives the repository's default branch.

```python
# Branch
{"type": "branch", "name": "main"}

# Commit
{"type": "commit", "sha": "..."}
```